A newly hired in-house attorney at a company with staff in several states assumes there is one standard for telling a contractor from an employee, and she wants to know what Claude will look for when she describes a proposed hire. The worker-classification skill in Anthropic's employment-legal plugin notes that jurisdictions commonly use one or more of five kinds of test: an ABC test, an economic-realities test, a common-law right-to-control test, a hybrid, or a purpose-specific statutory test.

Since a jurisdiction can use more than one, the skill tells Claude to research which test currently operates for each jurisdiction and purpose identified in intake. The list names types only. The skill says that it teaches the reasoning pattern and does not state the law, so every test formulation has to come from current research for the applicable jurisdiction.